**Q: How much weight can I put on `claude plugin eval` scores when a contractor wrote the plugin's hooks?**

Treat them as advisory. In Claude Code plugin evals, graders are the pass/fail checks applied to what Claude produced. A plugin's hooks and MCP servers run outside the sandbox that confines the agent under test, so they could modify the files those graders read, and the score would reflect the modified files. The caution applies in two situations: when someone else wrote any part of the plugin, and when you start the plugin's real MCP servers during the eval. Hooks written by a contractor put your plugin in the first situation, even if you wrote everything else.